**Q: In the resumable-upload example from Anthropic's google-drive-api skill, I assume `wc -c` is there because `stat` isn't portable?**

Correct. The example in claude-tag-plugins notes that `wc -c` works across GNU and BSD/macOS, whereas `stat -c %s` is GNU-only. It starts the Google Drive API v3 session through a `gdrive` command called with curl-style flags, then extracts the session URI from the `Location` header. A missing `Location` header means the session was not created, so the script prints the error and stops rather than sending the `PUT`.

```bash
SIZE=$(wc -c < demo.mp4 | tr -d ' ')

RESP=$(gdrive -X POST -i \
  "https://www.googleapis.com/upload/drive/v3/files?uploadType=resumable&fields=id" \
  -H "Content-Type: application/json; charset=UTF-8" \
  -H "X-Upload-Content-Type: video/mp4" \
  -H "X-Upload-Content-Length: ${SIZE}" \
  -d '{"name":"demo.mp4","parents":["FOLDER_ID"]}')
SESSION_URI=$(printf '%s' "$RESP" | grep -i '^location:' | tr -d '\r' | awk '{print $2}')

if [ -z "$SESSION_URI" ]; then printf '%s\n' "$RESP" >&2; else
  curl -sS -X PUT "${SESSION_URI}" -H "Content-Type: video/mp4" --data-binary "@demo.mp4"
fi
```